**Parallel tool calls on Claude Sonnet 5.5**

Parallel tool calls are several `tool_use` blocks, each one a request to run a tool, returned in a single response. Claude Sonnet 5.5 with adaptive thinking can produce them when the tools are independent. In a Claude Cookbook example it reasoned that London weather and outdoor tech news were unrelated requests, and it returned a `weather` call and a `news` call at once. A tool loop therefore has to execute every `tool_use` block in the turn.

```python
# Anthropic Python SDK
tool_use_blocks = [block for block in response.content if block.type == "tool_use"]
for tool_use_block in tool_use_blocks:
    ...  # run the tool named by tool_use_block.name
```